With parallel tool use in the Claude API, Claude can return several tool calls in one turn, and the application chooses an execution strategy based on what its tools do. Independent, read-only operations are usually safe to run in parallel, which lowers latency. Tools that have side effects, share state, or carry ordering requirements might be better run sequentially. Weather lookups for two cities fit the first group, and a file write that a later call depends on fits the second.